Invoices & Payments for GoHighLevel is a MakeBox plugin listed in the Claude plugin marketplace. Its listing names five main jobs. A user can see who owes them money in GoHighLevel and how long the amount has been owed, send invoices and payment reminders after approving them, set up recurring invoices, check which amounts were paid, and record payments received in cash or by bank. Invoices and reminders are not sent until the user has approved them.